The owner of a small analytics firm has a personal access token for an MCP server that his agent should use. It sits in a text file on his laptop, labelled by a comment, and no OAuth flow is involved.

A static bearer credential fits. In the Claude API's Managed Agents beta (header `anthropic-beta: managed-agents-2026-04-01`), this vault credential holds a static token to send to an MCP server, such as an API key or personal access token. He creates it with POST `/v1/vaults/{vault_id}/credentials` and a body like this one:

```json
{
  "auth": {
    "type": "static_bearer",
    "token": "bearer_exampletoken",
    "mcp_server_url": "https://example-server.modelcontextprotocol.io/sse"
  },
  "display_name": "Example credential",
  "metadata": {"environment": "production"}
}
```

The optional `display_name` (up to 255 characters) replaces his comment, and the optional `metadata` holds up to 16 key-value pairs. The token is not returned in the response.